"We didn't want to solve one problem by creating another." The concern was that safeguards against the most serious frontier-model risks have to coexist with protection of customers' data privacy, regulatory obligations, and ability to run, audit, and attest to their own controls. Both goals, on this view, must carry equal weight in the architecture. The position belongs to Meir Amiel, Salesforce's President and Chief Trust and Infrastructure Officer, who stated it in an interview Anthropic published on December 18, 2026.